"Someone outside an allowlist changed an attestation" is the sample Security posture rule for unexpected editors. It alerts when an attestation is recorded, changed, saved again, or cleared by someone missing from `allowed_user_ids`, the list of attestation managers' `user_id` values that you keep in your security information and event management (SIEM) system.

```sql
type == "org_security_control_attestation_updated"
AND actor.type != "system_actor"
AND NOT (actor.type == "user_actor" AND actor.user_id IN allowed_user_ids)
```

Among Compliance API Activity Feed actors, only a listed `user_actor` or a `system_actor` passes without an alert.